**We're retiring our Enterprise Frontier Safeguards bucket, but S3 won't let even our admin permanently delete versions under `slab/`. What's blocking it?**

The bucket policy is. Anthropic's CloudFormation template for a customer-held Amazon S3 bucket under Enterprise Frontier Safeguards (EFS) includes this statement:

```yaml
- Sid: NobodyHardDeletesSlabVersions
  Effect: Deny
  Principal: "*"
  Action: s3:DeleteObjectVersion
  Resource:
    - Fn::Sub: "${RetentionBucket.Arn}/slab/*"
    - Fn::Sub: "${RetentionBucket.Arn}/safeguards-data/slab/*"
```

`RetentionBucket` is the bucket that the stack creates. Because the principal is `"*"`, the denial covers your administrator along with everyone else: while the statement stands, no request can permanently delete an object version in those two folders. The bucket's lifecycle rules are unaffected and go on removing versions. When you need to empty the bucket, take `NobodyHardDeletesSlabVersions` out of the policy first.